More than 500 high-severity open-source software vulnerabilities were discovered by Claude and fixed with its help, as Anthropic disclosed in February, according to an article dated July 21, 2026. The figure illustrates a claim that AI models do better at reasoning across multiple steps and components. That ability matters at deployment, where AI means fewer vulnerabilities arrive but the remaining ones rank among the subtlest. The claim and example come from Anthropic Deputy CISO Jason Clinton in "How Anthropic secures its AI-native software development lifecycle."